**Q: I'm new to this and not using npm. I added the Zoom Video SDK to my HTML page with a script tag, but there's no `import` line now. How do I get hold of the `ZoomVideo` object that tutorials use?**

Read it from `WebVideoSDK.default`. The Zoom plugin's session join pattern example, in the anthropics/knowledge-work-plugins repository, notes that the CDN version of the Zoom Video SDK for web, meaning the build loaded through a script tag such as `zoom-video-sdk.min.js`, exports as `WebVideoSDK.default`. Assign that value to `ZoomVideo` first, and then create the client:

```html
<script src="js/zoom-video-sdk.min.js"></script>
<script>
  const ZoomVideo = WebVideoSDK.default;
  const client = ZoomVideo.createClient();
</script>
```

That assignment takes the place of importing `ZoomVideo` from `@zoom/videosdk`, which is how the NPM version gets it.